Deciding which lines of a device log deserve attention is part of the job given to one subagent in the fictional Tamberwick Home support desk, an example in Anthropic's single-agent-loop-kit. After retrieving the log that belongs to a serial number, the agent is told to treat codes on ERR lines as the ones that matter, to read WARN lines as informational, and to look up each error code it comes across. These instructions come from `examples/support-desk/app/prompts/diagnostics.md`, a prompt in the example's "before" system, which keeps its gaps for auditing and is not for copying as a base.